Someone who wants Claude to build a Claude.ai artifact with richer tooling, such as React, Tailwind CSS and shadcn/ui across several files, has a short procedure to follow. Artifacts are the interactive content that Claude creates and shows next to the chat. Anthropic's instructions of November 12, 2025 were to enable the relevant skill first and then, while building artifacts, ask Claude to "use the web-artifacts-builder skill."